A consultant is reproducing a published example that generates financial workbooks with Claude, and he wants his settings to match the original before changing anything. He needs to know which model to name and what output limit to set.

In the Claude Cookbook notebook "Claude Skills for financial applications" (October 15, 2025), Skills requests use the model `claude-sonnet-5-5` with `max_tokens=4096`. The model ID is stored once in a constant, and the notebook's Python helper for Skills requests passes it to the beta Messages call:

```python
MODEL = "claude-sonnet-5-5"

response = client.beta.messages.create(
    model=MODEL,
    max_tokens=4096,
    container={"skills": skills},
    tools=[{"type": "code_execution_20250825", "name": "code_execution"}],
    messages=[{"role": "user", "content": prompt}],
    betas=["code-execution-2025-08-25", "files-api-2025-04-14", "skills-2025-10-02"],
)
```

Here `client` is an `Anthropic` client from the Python SDK, `skills` is the list of Skills to use, such as the Excel one, and `prompt` is the consultant's request text.